The selector prompt in the `route` function of the December 2024 Claude Cookbook notebook "Basic workflows" asks the model to pick a support team using chain-of-thought, meaning the reasoning is written before the answer. It requests this XML format:

```
<reasoning>
Brief explanation of why this ticket should be routed to a specific team.
Consider key terms, user intent, and urgency level.
</reasoning>

<selection>
The chosen team name
</selection>
```

The explanation goes in `<reasoning>` tags first, and the team name follows in `<selection>` tags. This Python function is a sample, not production code.